Every reply from a pizza-ordering bot has to update the basket, so the developer long ago told Claude Sonnet 4.6 that it must call the basket tool on each turn. Pointed at Claude Sonnet 5.6, the same Messages API request comes back as an error.

Requiring a tool call is known as forced tool use, and Claude Sonnet 5.6 returns errors for it. The tool choice values `any` and `tool` are the ones to remove. A request to `claude-sonnet-5-6` should use `auto` or `none`, and code that relied on forcing needs one of the alternatives to forced tool use in its place.

The change affects code migrating from Claude Sonnet 5, Claude Sonnet 4.6, Claude Sonnet 4.5, Claude Sonnet 4, Claude Haiku 5.5 and Claude Haiku 4.5.